**`iss`: the customer's issuer URL, with `tenant` as its last part**

`iss` in a Claude Managed Agents workload authorization grant is the issuer URL of the customer, meaning the organization that runs the agents. The grant is a short-lived JWT and the feature is in beta. Anthropic sets `iss`, and it also sets `tenant` to the ID at the end of that URL:

```json
{
  "iss": "https://identity.anthropic.com/issuers/iss_abcdefghijklmnopqrstuv",
  "tenant": "iss_abcdefghijklmnopqrstuv"
}
```

The ID is opaque.